Keeping an EHR and clinical tools away from Claude Tag's own credentials comes down to never connecting them. Claude Tag, Claude's presence in Slack, starts with no credential for any outside system, and gains one only when someone with authority adds a connection: an Owner, or on Enterprise also a Claude Tag admin or channel manager. A healthcare organization can verify the result channel by channel, checking each approved channel's resolved access in the table named `Claude’s access`. Members' own claude.ai connectors need separate attention.